Hana codes on a small laptop with her terminal squeezed beside a browser window. A colleague showed her a side panel that previews dangerous commands, but on her machine the preview appears as a strip above where she types.

That is how the Blast Radius mod for Claude Code is meant to behave. A pane needs room, and in a narrow terminal Claude Code doesn't place it. The mod checks `isPlaced`, and when the pane hasn't been placed, it draws the same report in the `AbovePrompt` band, the area above the prompt, instead.

The side pane needs a terminal about 144 columns wide or more; a demo screenshot shows `git reset --hard` in the band at 120 columns. In the band, Hana presses `1` for Proceed or `2` for Cancel while the input is empty.